# Briefing: Claude at Quant, Market-Making, Digital Asset and Event Contract Firms

This briefing summarizes what Anthropic's guide "The AI Investment Firm" recommends for four trading strategies.

**Quantitative and systematic.** The guide gives a single starting point, Claude Code inside the research codebase. Two processes are distinctive to these firms. Agent fleets propose, implement and score signals, and papers are replicated on internal data.

**Market making and high-frequency trading.** Engineering, incident investigation and post-trade analysis come first. The distinctive work is forensics over logs and tick data (the fine-grained record of trades and quotes). One limit accompanies this entry: agents stay out of the latency-critical path.

**Digital assets.** Engineering appears here too, alongside smart-contract review and exchange-versus-chain reconciliation. On-chain data, meaning data recorded on a blockchain, is treated like any other market data. Unsigned transactions are decoded and simulated, so the signers can see what they're approving.

**Event contracts.** These firms are advised to start Claude on contract resolution, cross-venue pricing and newsflow. An event contract settles on the outcome of an event, and the process particular to these firms is reading each contract's rules and resolution source.

**Points of contrast.** Of the four, only the quantitative and systematic entry names a specific product, Claude Code. Market makers and digital asset firms share engineering as a starting point. The event contracts entry lists no engineering task.